# Worked example: a two-turn conversation with Claude Haiku 4.5 on Amazon Bedrock

This Python example uses boto3 to ask a question and then a follow-up. It assumes that AWS credentials are already set up. The first request goes out through the `converse` method of the Bedrock Runtime client.

```python
import boto3

client = boto3.client("bedrock-runtime", region_name="us-west-2")
model_id = "us.anthropic.claude-haiku-4-5-20251001-v1:0"

user_message = {
    "role": "user",
    "content": [{"text": "Define quantum computing"}]
}

response = client.converse(
    modelId=model_id,
    messages=[user_message]
)
```

Two message types are now in play. The one you wrote has the role `"user"`, which marks content fed into the model. The reply has the role `"assistant"`, which marks content that the model produced.

Because Bedrock returns the assistant message in exactly the format of a user message (a role plus a content list), it can go into the next request's `messages` list. The second request alternates the roles: user, assistant, user.

```python
assistant_message = response["output"]["message"]

follow_up = {
    "role": "user",
    "content": [{"text": "Now say it in one sentence."}]
}

response = client.converse(
    modelId=model_id,
    messages=[user_message, assistant_message, follow_up]
)
```

To display the second answer without the surrounding metadata, follow the path down to the text of the first content item:

```python
print(response["output"]["message"]["content"][0]["text"])
```

Notice that the example reads the response at two depths. It keeps the whole assistant message when extending the conversation, and it goes down to `["content"][0]["text"]` when only the generated words are needed. A longer conversation chains more requests in the same alternating pattern.